**Is the tool search tool ZDR-eligible, and what happens to my tool definitions after a call?**

Yes, the tool search tool on Claude Platform is eligible for zero data retention (ZDR), with one qualification: restrictions apply to Covered Models. As for the definitions, tool search is a server-side tool that Anthropic runs. On each call, the tool definitions included in that request are searched in memory. Once the response has been returned, nothing from the search is stored. This fits the way the feature is used, since every request carries the full set of definitions in its `tools` array, including those marked `defer_loading: true`.